Keeping Claude out of unauthorized ClickFunnels workspaces depends on two choices that a user makes while connecting: picking exactly which workspaces Claude may access, and granting per-category read/write permissions. Each request is then scoped to what was granted. This account of access control comes from the Claude marketplace listing for the ClickFunnels connector, which states that "Claude can never reach workspaces you didn't authorize."